**An annotated values excerpt for the MCP tunnel Helm chart**

The excerpt below customizes Anthropic's Helm chart for MCP tunnels on Claude Platform (research preview) in a release with programmatic access (Workload Identity Federation).

```yaml
gateway:
  config:
    routes:
      docs: http://docs-mcp.internal:8080
networkPolicy:
  egress:
    enabled: true
api:
  wif:
    tokenFile: /var/run/oidc/token
```

**`routes`.** The key `docs` becomes a subdomain, giving `https://docs.<your-tunnel-domain>/<path>`, where the upstream MCP server determines `<path>`. For the sample server under the key `echo`, the result is `https://echo.<your-tunnel-domain>/mcp`.

**The rest of `gateway.config`.** Fields here are handed to the proxy configuration file, so `upstream.allowed_ips`, `log_level` or `upstream.tls` could be added. Three fields are absent on purpose: the chart always supplies `listen_addr`, `tls.cert_file` and `tls.key_file`, and values written for them here do nothing.

**`networkPolicy.egress.enabled`.** Egress restriction is optional, and this line alone is incomplete. `networkPolicy.egress.mcpServers` needs pod label selectors or CIDR ranges that cover the `docs` server. Traffic from cloudflared to the tunnel edge has its own allowance, `networkPolicy.egress.cloudflaredEgressCIDRs`. Ingress needs no entry, since the default `networkPolicy.ingress.enabled: true` already denies it to the proxy pod.

**`api.wif.tokenFile`.** The path is an example. The chart sets `ANTHROPIC_IDENTITY_TOKEN_FILE` to it, and the setup component reads its OIDC token there in place of the default projected ServiceAccount token. This suits another identity provider, such as Vault, SPIFFE or a cloud-SDK sidecar. The file must be mounted, which takes `setup.extraVolumes` and `setup.extraVolumeMounts`.